The Token Broker is a component used by the Command Service in the High-Volume Meeting Platform architecture of the partner-built Zoom plugin for Claude. It is the answer to token refresh contention, the situation where several parts of a system compete to refresh a token. The pattern has a single token broker perform the refresh, and it does so under a distributed lock, a lock shared across separate processes or machines.